**Q: If I step away and the prompt cache expires, how much will Claude Code have to re-cache when I come back? Can the status line show that?**

Yes, through `prompt_cache.recache_tokens_if_cold`, available in Claude Code v2.1.251 or later. It is the number of tokens the next request re-caches if the cache has gone cold, meaning past its lifetime, by the time that request goes out.

Expect a gap in the data: immediately after a compaction or a clearing of old tool results, the field is `null` until the next request records the size of the rewritten conversation. A fallback handles that:

```bash
jq -r '.prompt_cache.recache_tokens_if_cold // empty'
```